**Why a Claude apps gateway didn't try the next upstream**

A `429` that never reached a second provider may come from an upstream with `forward_user_identity: true` answering a request that included the developer's email. A `403` can stop at Amazon Bedrock (gateway v2.1.348 or later) if the request had a user profile ID and neither the gateway's AWS credentials nor Bedrock IAM permissions caused it; Anthropic may have restricted or banned the profile. Outside those cases, the Claude apps gateway's failover covers timeouts, `5xx`, `429`, `401`, `403`, and, from gateway v2.1.198, `404`. Remaining `4xx` statuses are blamed on the request itself and never fail over.